**Briefing: the Crypto.com plugin for Claude**

Crypto.com has a listing in the Claude marketplace, at claude.com/marketplace/plugins/crypto-com. Its subject is market data for cryptocurrency tokens, and the data comes from Crypto.com. The listing's one-line summary reads "Real time prices, orders, charts, and more for crypto", and an "Add to Claude" link on the page is the way to add the plugin to Claude.

*What it provides.* According to the listing, the plugin offers the following for cryptocurrency tokens:

- real-time price quotes
- order books
- conversions
- candlestick charts

The description follows these four items with "and more", so they are named examples of the plugin's coverage and the list is left open.

*What it contains.* The listing names nine tools, which are the individual functions that the plugin supplies. In the listing's order and spelling, they are:

1. `get_trades`
2. `get_mark_price`
3. `get_instruments`
4. `get_instrument`
5. `get_index_price`
6. `Get_candlestick`
7. `Get_tickers`
8. `Get_ticker`
9. `Get_book`

*How the names read.* All nine names begin with the word "get" followed by an underscore. The first five are printed with a lowercase "g" and the last four with a capital "G". Two of the names end in "price", namely `get_mark_price` and `get_index_price`. Each tool appears on the listing as a bare name, without parameters or an individual description.